Whether a company runs one plant or several has to be known before any plant-specific detail is recorded, and Claude is told to ask that first. Time configuration, vocabulary and the capability profile, numbered 4, 5 and 7, all depend on the site. That dependency is the reason the `onboarding` skill of the Claude for Manufacturing plugin does not leave its Sites group to the end of the interview and numbers it 6.